The three `content_block_*` events in a Claude API stream trace the life of one content block, such as a text or `tool_use` block. `content_block_start` announces the new block. `content_block_delta` then carries an incremental update for each token or chunk. `content_block_stop` fires when that block is finished. This Python SDK loop handles all three:

```python
with client.messages.stream(
    model="claude-opus-5-6",
    max_tokens=64000,
    messages=[{"role": "user", "content": "Explain photosynthesis"}]
) as stream:
    for event in stream:
        if event.type == "content_block_start":
            print(f"[{event.content_block.type}]")
        elif event.type == "content_block_delta":
            if event.delta.type == "text_delta":
                print(event.delta.text, end="", flush=True)
        elif event.type == "content_block_stop":
            print()
```